Henrik writes technical manuals and keeps typing his team's shorthand "sg" into Claude Code when he means the style guide. He fixes it by hand each time and would rather have the message corrected on its way out.

A Claude Code mod can rewrite a prompt typed as plain text. It registers a hook, a function Claude Code runs on a named event, for `prompt.submit`. The hook reads the prompt from `e.text` and returns `next({ ...e, text: newText })`, which passes a modified copy of the event onward. In JavaScript:

```javascript
on('prompt.submit', async ($, e, next) => {
  const newText = e.text.replace(/\bsg\b/g, 'style guide')
  return next({ ...e, text: newText })
})
```

The change is visible to Henrik: the transcript and his prompt history both show the new text, and Claude receives it too.